**Word banks in the `k12-lesson-differentiation` social studies reference**

Word banks, in the social studies reference of Anthropic's `k12-lesson-differentiation` skill, hold discipline-specific vocabulary. They are not a device for choosing the argument or the answer. Although they are listed among acceptable below-level scaffolds, they are not limited to the Below tier. Rule R8, which carries the skill's UDL defaults, places them on all tiers by default, so the Below, At and Above worksheets each have one.